**`previous_message_id`: latest response, used once**

`previous_message_id` tells a message thread (beta) on the Claude Messages API which response a continue request follows. Two rules govern the value. It should always be the `id` of the latest response, and any given response `id` can be continued a single time. Messages are only ever added to the end of a thread, which is append-only.

```json
"thread": {"type": "continue", "previous_message_id": "<previous response id>"}
```